**Anthropic PHP SDK 0.9.0**

Version 0.9.0 of the Anthropic PHP SDK (`anthropic-sdk-php`) was released on 2026-04-01. It gave the `APIStatusException` exception class an error type field. Message responses gained structured `stop_details`, and Bedrock gained support for API key authentication. Code on current versions should account for a later change: version 1.25.0 (2026-12-22) made `stop_details` a union in the beta types, so its type must be checked before a refusal's fields are read.